Zomato reported that its engineers had Anthropic's commerce blueprint, a repository of reference shopping and merchant agents for Claude, running with no blockers, and that "the setup worked exactly as documented." The company said the practices built into the blueprint, from tool iteration limits to prompt caching, are the ones it recognized from building Zomato's own agent. It predicted that teams standing up their first agent on Claude will skip weeks of trial and error.